**Manage access** for Claude Enterprise smart reports stores each delegate's scope: the groups, departments, or cost centers they can report on. A user who is removed from the organization can no longer run reports, and their saved scope is usually removed at the same time. The exception to plan for is an identity provider that removes users through SCIM. In that setup, remove the person in **Manage access** first, so that their old scope isn't kept if they are added back later.